**We've used Claude in Slack for ages. Is Claude Tag a whole separate product we have to relearn?**

No relearning needed. Claude Tag is the successor to the earlier Claude in Slack and lives in the same place; Claude in Slack switched over to it on August 3, 2026. The ways you already work with Claude in Slack carry on. What's added is that Claude now holds context from one day to the next, sets up its own follow-ups, checks in without being asked (for example, posting when a job finishes), and operates under an identity of its own. Claude Tag is in beta on Team and Enterprise plans, and a Primary Owner or Owner opts the organization in.